The pause operation on a scheduled deployment, the Claude Managed Agents (beta) resource that starts sessions on a cron schedule, looks forward only. From the moment of the call, scheduled triggers are suppressed and the deployment's `paused_reason` becomes `{"type": "manual"}`. Any session that an earlier deployment run already started is left alone and continues its work. In the Python SDK, pausing an existing deployment looks like this:

```python
client.beta.deployments.pause(deployment.id)
```